The billing settings in Claude, found at Settings > Billing, are where a Claude Pro subscription is canceled. This holds after a switch from monthly to annual billing: a Pro subscriber on the annual plan can cancel the subscription at any time from those settings. The Claude Help Center article "How do I cancel my paid Claude subscription?" gives more information about canceling.